The lead engineer for an elevator-maintenance dispatch tool has his Amazon S3 bucket ready, but the workspace save complains about Human Review, and no AWS change makes a difference.

Enterprise Frontier Safeguards (EFS, in beta on Claude Platform) reports this when it needs Anthropic Human Review off. Turning it off has two conditions, both at the organization level.

The first is Anthropic's approval. If the organization lacks it, an Organization Admin accepts the terms. If the terms aren't offered, the engineer asks his Anthropic account team.

The second is the organization's own policy, which must not require Anthropic Human Review. Under such a policy, the **Enterprise Frontier Safeguards** card in the Claude Console might show **Ineligible**, and he asks an admin to change the policy. The failed save changed nothing in the workspace.